**Q: If I switch on computer use, does Claude instantly get access to every app I have installed?**

No, access is granted app by app. With computer use in Claude Cowork or Claude Code (Claude Desktop, beta for Pro, Max, and Ultra plans), Claude asks permission before accessing each application. A prompt appears, and Claude can't interact with that app until you approve. Certain sensitive apps, namely investment and trading platforms and cryptocurrency apps, are blocked by default. You can also add apps to the app blocklist, and any request from Claude to use a blocked app is denied automatically. One limit: an action in an approved app can still affect another app, such as a clicked link opening in Chrome.